Yuki, a tax preparer, is drafting instructions so Claude can help with her firm's filings. Her first draft explains what a spreadsheet is and barely mentions how her office actually sequences its work.

Step 4 of the skill-creator guide, editing the skill, resets the audience. The guide sits in the plugin-dev plugin of anthropics/claude-plugins-official, and a skill is a package that extends Claude's capabilities. Whether the skill is newly generated or existing, the guide says to remember that it is being created for another instance of Claude to use. The focus belongs on information that is beneficial and non-obvious to Claude.

The guide names three things to consider: procedural knowledge, domain-specific details and reusable assets that would help another Claude instance execute the tasks more effectively. Yuki cuts the general explanation and writes down her office's own order of steps and templates.